**Auditing several repos for API version `2026-10-21`**

*I have six .NET solutions that call Claude, all with different versions of the `Anthropic` package. How do I tell from the version numbers which ones predate `2026-10-21`?*

Sort them by major version and draw the line at 13. Version 13.0.0 of the `Anthropic` NuGet package, the official C# SDK for the Claude API, is the first release whose requests use API version `2026-10-21`. A solution on an earlier major, such as 11 or 12, uses whichever API version was current when that major was released.

Watch for anything at 3.X or below. Those `Anthropic` versions were the tryAGI community-built SDK, which has since moved to `tryAGI.Anthropic`. The package is the official Anthropic SDK as of version 10+.